UTF-8 is the encoding you get when Claude Code redirects command output into a file on Windows under PowerShell 5.1. This covers both redirection forms, `>` and `>>`. The behavior belongs to the PowerShell tool, a preview feature through which Claude runs PowerShell commands natively. PowerShell 5.1 comes into play as the fallback: Claude Code auto-detects `pwsh.exe` for PowerShell 7+ first and otherwise uses `powershell.exe`.